# Briefing for estimators: drawings and revisions at RFQ intake

**Subject:** how the intake form contract (version 7) in Anthropic's claude-for-manufacturing plugin handles drawings, drawing revisions and revised requests for quote (RFQs). The form is emitted by `customer-inquiry-intake` and consumed by `quote-build`.

**Tolerances.** The rule is absolute: "Never infer a tolerance from a drawing." When a drawing is an image with no dimensions in text, the skill extracts what is visible and marks the line for human review. Each `specs` entry must have both a `source_ref`, saying where the value came from, and a `reading_basis`, saying how it was read. An entry lacking either is not permitted. A valid one looks like this:

```yaml
- { characteristic: "true position, 4x mounting holes", nominal: "0.0005 in", tolerance: "max", reading_basis: printed_callout, source_ref: "4471-B-drawing.pdf:p2, view A, zone C4" }
```

**Drawing revisions.** Two facts land on the missing register (`missing_register`, the list of things never stated) when absent or in doubt:

- *No revision on the drawing.* A quote has to say which revision it is priced to, and here nobody can.
- *A pending change the customer mentions,* such as "engineering may open up the bore in the next rev". It is recorded as a risk to the revision being quoted, sourced to the customer's words. The reasoning is that pricing a revision about to be replaced means pricing the wrong part.

**Revised RFQs.** When the customer sends an RFQ that revises an earlier one, `supersedes_rfq` is set so the two are linked, not duplicated. Letting the revision create a second inquiry is how a plant ends up quoting the same job twice against different requirements.